**Q: Which Node packages for pushing Zoom recordings into S3?**

Two AWS SDK packages, in the example from the Recording & Transcription guide of the partner-built Zoom plugin for Claude (anthropics/knowledge-work-plugins). It takes `S3Client` from `@aws-sdk/client-s3` and the `Upload` class from `@aws-sdk/lib-storage`. The upload gets four params: `Bucket`, `Key`, `Body` (a stream) and `ContentType: 'video/mp4'`. The function awaits `upload.done()` before it returns the Amazon S3 location of the recording.

```javascript
const { S3Client, PutObjectCommand } = require('@aws-sdk/client-s3');
const { Upload } = require('@aws-sdk/lib-storage');

async function uploadToS3(stream, key) {
  const s3 = new S3Client({ region: 'us-east-1' });
  
  const upload = new Upload({
    client: s3,
    params: {
      Bucket: 'zoom-recordings',
      Key: key,
      Body: stream,
      ContentType: 'video/mp4'
    }
  });
  
  await upload.done();
  return `s3://zoom-recordings/${key}`;
}
```